An 80% cap, identified as the post-2017 federal limit, restricts how much net operating loss (NOL) a profitable period can use. When pre-tax income (EBT) is positive, the NOL utilized is the smaller of the beginning NOL balance and `EBT × 80%`, and taxable income is EBT less that amount. With EBT at or below zero, utilization and taxable income are both 0. Taxes payable are floored by `MAX(0, Taxable Income × Tax Rate)`, since losses create an NOL asset instead of negative tax. Anthropic's 3-statement-model skill in anthropics/financial-services specifies this in `formulas.md`.